**Q: With the computer toolset in the Claude beta Messages API, I've assumed every click should be preceded by a `mouse_move` to put the pointer on the target. True?**

That is mistaken. The description of `mouse_move` says: "Use this ONLY to hover without clicking; otherwise use a click action directly." Click actions such as `left_click` can act at a specified (x, y) pixel coordinate themselves.

For hovering, `mouse_move` takes a `BetaComputerMouseMoveInput` and moves the cursor to its `coordinate`. That field is an array of exactly two numbers, x pixels from the left edge followed by y pixels from the top edge. An input that hovers 320 pixels across and 180 pixels down is:

```json
{
  "coordinate": [320, 180]
}
```